The **Report a problem** dialog in the Claude Code VS Code extension sends nothing to Anthropic in two situations: when Claude Code runs on a third-party provider, and when no Anthropic credentials are present. The dialog states this up front, before you begin writing, so you know the submission won't be transmitted. The same applies when the dialog is opened with `/bug` or `/feedback`. With Claude Code v2.1.284 or later, submitting in these cases saves a local archive.